**`last_assistant_message` in Claude Code Stop hooks**

`last_assistant_message` is an input field of the Claude Code `Stop` hook, which runs when the main agent has finished responding. It holds the text content of Claude's final response, so a hook can get that text without parsing the transcript file. Hooks that act on the just-completed turn, such as read-aloud or notification hooks, should prefer it to `transcript_path`, because the transcript isn't guaranteed to include the final message at Stop time on all versions.

```bash
#!/bin/bash
INPUT=$(cat)
MESSAGE=$(echo "$INPUT" | jq -r '.last_assistant_message')
```